**Delegation and Description in the 4D Framework**

Delegation and Description are two of the four competencies in the 4D Framework for AI Fluency, a model for collaborating effectively with AI tools such as Claude. Delegation is deciding which work humans should do, which work AI should do, and how tasks are distributed between them. It includes understanding your goals and AI capabilities and making strategic choices about collaboration. Description is communicating effectively with AI systems, which covers clearly defining outputs, guiding AI processes, and specifying the behaviors and interactions you want.